**What did Anthropic add to Claude's computer use in early September 2026?**

On September 2, 2026, Anthropic announced Background mode for computer use. Computer use is the feature that lets Claude operate apps on your computer, and Background mode lets it do that on a Mac in the background instead of taking over the machine. It works in Claude Cowork and Claude Code. The release was a beta, offered on Pro and Max plans, so it was not yet a finished general release when it was announced.